**Can someone give me a curl one-liner for listing service accounts on the Claude API? And is `$ANTHROPIC_API_KEY` just my Admin API key?**

Here is Anthropic's example call to the List Service Accounts endpoint:

```bash
curl https://api.anthropic.com/v1/organizations/service_accounts \
    -H 'anthropic-version: 2026-10-21' \
    -H "Authorization: Bearer $ANTHROPIC_API_KEY"
```

Despite the variable's name, an Admin API key does not belong in it. `GET /v1/organizations/service_accounts` accepts only an OAuth access token with the `org:admin` scope as the Bearer credential. Get that token by running `ant auth login --scope org:admin` or through a workload identity federation rule. With no query parameters, the call returns up to 20 non-archived service accounts, newest first.